**Q: `claude plugin validate` warns about the `themes` and `monitors` keys at the top of my Claude Code plugin's manifest. Is my plugin broken?**

The warning is about placement. Claude Code 2.1.129 (May 6, 2026) changed plugin manifests so that `themes` and `monitors` should be declared under an `"experimental"` object. In that release, top-level declarations still worked, but `claude plugin validate` warned about them. Move both keys, with their existing values, so the manifest has this outline:

```
"experimental": {
  "themes": ...,
  "monitors": ...
}
```

After the move, run `claude plugin validate` again to check the manifest.